To track down duplicate lookups, a developer at a museum ticketing office wants to remove Claude's membership-database password for an afternoon and restore it afterwards. The colleague who first entered the password has left, and nobody has checked where else it is kept.

There is no restore step. The password is a credential in a Claude Tag Bundle, which holds credentials that Claude uses for outside services from Slack. In the Claude Tag API (beta, Claude Enterprise organizations only), deleting a credential can't be undone. Adding it again requires the organization's own copy of the secret, and the API can't supply one, because none of its responses holds the secret.

So the developer first confirms that the team has the password. Then the deletion ends Claude's access within about a minute, and the credential can be added again later from that copy.